**Stopping a forwarded authorization link from working**

An attacker who hands an authorization link to a victim succeeds only if the server lets one person begin the request and another finish it. The Model Context Protocol (MCP, 2026-07-28) closes the gap with a MUST: whoever completes the authorization flow has to be the end-user who, through the MCP client, started the request. No single technique is prescribed, since there are many and the right choice varies by implementation. The obligation falls on MCP servers that use URL mode elicitation, the mode that directs users to external URLs.